**Is the cap on linked cloud accounts 10 in total, or 10 per provider?**

Per cloud. By default you can link 10 accounts on each cloud, so AWS accounts, Google Cloud projects, and Azure subscriptions are counted separately.

That allowance may not be yours alone. Organizations that are linked together in Anthropic's Verification Portal share the limit, so if a linked organization has seven AWS accounts, three remain under the default. Past the limit, the portal shows "Account limit reached".

A second limit applies to each account: it can be linked to one organization at a time, and only Anthropic can move it to another.